**Sign in with Microsoft** is the page that Claude Desktop on 3P with Microsoft Foundry shows at first launch when in-app Entra ID sign-in is configured. It appears when the tenant and client IDs (`inferenceFoundryTenantId` and `inferenceFoundryClientId`) are set and `inferenceCredentialKind` is `interactive`. Clicking the button starts a sign-in against `login.microsoftonline.com`. The steps that the user sees next depend on `inferenceFoundryAuthFlow`, which selects the device-code, browser or broker flow.